**Handover questions for a new maintainer of a Claude Agent SDK project**

*Where does the agent get its skills, commands, and memory?*
The Claude Agent SDK loads them automatically from the project's `.claude/` directory and from `~/.claude/`. Claude Code loads them the same way.

*How do plugins differ from that?*
A plugin is a package of skills, agents, hooks, and MCP (Model Context Protocol) servers. The SDK loads a plugin by its local path.

*Can our users sign in with their claude.ai accounts?*
Not without prior approval from Anthropic. Third-party developers are not allowed to offer claude.ai login or rate limits for their products, and that includes agents built on the Agent SDK. Use API key authentication instead.

*Which terms apply once customers use the product?*
Anthropic's Commercial Terms of Service govern the SDK, including when it powers products and services made available to your own customers and end users. A specific component or dependency may be covered by a different license. Where that is so, the component's LICENSE file says so, and the Commercial Terms give way to that extent.

*Where do I follow releases and report defects?*
Each language has its own GitHub repository, holding both a CHANGELOG.md and the issue tracker:

| SDK | Repository |
| - | - |
| Python | `anthropics/claude-agent-sdk-python` |
| TypeScript | `anthropics/claude-agent-sdk-typescript` |

The changelog lists SDK updates, bug fixes, and new features, and bugs are reported as issues in the repository for the language you use.